`temperature`, `top_p`, and `top_k` are sampling parameters that a Messages API request to Claude Opus 5.6 must omit. A second rule covers prefill, meaning an assistant turn supplied as the last entry in `messages`: requests to `claude-opus-5-6` must not end that way. Breaking either rule can return a 400 error, whichever model the code previously called.